Under extended thinking, the deprecated fixed-budget mode of the Claude Messages API, a model such as Claude Opus 4.5 opens each assistant turn by thinking. The difficulty of the request makes no difference, so a trivial question gets a thinking step too. Apart from that timing and the `budget_tokens` setting, the mechanics are shared: thinking blocks, summaries, signatures and billing follow the same rules as all thinking on Claude Platform. Claude 4.7 and later models do not support the mode.